**Q: Is there a self-assessment somewhere that helps me turn "we're not ready for agents" into actual next steps?**

Yes, in the organizational checklist lesson of Claude Academy's course "Building Effective Human-Agent Teams". Its exercise, titled "Try it: how ready is your team?", asks you to rate five statements about your team. From your ratings it assembles a prompt, and you then take that prompt to Claude to work the gaps into a plan. The plan itself comes from that step with Claude, while the exercise supplies the prompt. The same lesson sets out five readiness questions for multiplayer AI (agents joining a team's work), on open information, written owners, tools, checks on agent work, and a written north star.